**Where does `session.Close()` belong in a Go program that gives Claude MCP tools?**

Defer it immediately after connecting, in a function that doesn't return until the tool runner has finished. With Anthropic's Go SDK, the Model Context Protocol (MCP) session you pass to `mcp.NewBetaTool(mcpTool, session)` has to stay open for as long as the beta tool runner is working, and not merely while the tools are being listed and converted.

```go
session, err := mcpClient.Connect(ctx, &mcpsdk.CommandTransport{Command: exec.Command("mcp-server")}, nil)
if err != nil { log.Fatal(err) }
defer session.Close() // keep it open until the runner is done
```

`mcpsdk` is the alias for `github.com/modelcontextprotocol/go-sdk/mcp`, and `mcpClient` is the client built with `mcpsdk.NewClient`. An explicit close placed before the run would be too early.